Local stdio deployment means a Model Context Protocol (MCP) server run as a script through `npx` or `uvx` on the user's machine. The decision matrix in the `build-mcp-server` skill, part of Anthropic's `mcp-server-dev` plugin, recommends it for a personal prototype, and gives the tool pattern as "Whatever's fastest". The same skill marks local stdio as not recommended for distribution, since users need the right runtime and the developer can't push updates.